**Briefing: the Radix Underwriting connector and expense benchmarking**

*What the product is.* The Claude marketplace lists a plugin called Radix Underwriting. It pairs a set of skills with a bundled connection to the Radix Underwriting MCP server, where MCP means Model Context Protocol.

*Where it connects.* The server address is underwriting-mcp.radix.com, and the included connector that reaches it is also named Radix Underwriting.

*The skill covered here.* One of the plugin's skills, expense-benchmark, examines the operating expenses of a Radix deal, which is a property's record in Radix. It benchmarks those expenses against comparable deals, often called comps.

*How the comparison set is formed.* Three points define it:

1. The set holds the 10 closest comparable deals.
2. Those deals come from the same account as the deal under review.
3. Matching happens in order. Year built, building type, asset class and quality come first; market and size follow.

*An illustration.* Suppose an analyst asks Claude to benchmark one deal's expenses. The skill draws its candidates from that deal's account, matches them on when they were built, their building type, their asset class and their quality, and then considers market and size. The deal's operating expenses are measured against the 10 nearest matches. A similar property held in a different account is not part of the comparison, since the skill works within the same account.